The owner of a translation agency asks why her terminology-lookup assistant seems to count Claude's reasoning in two places. Her developer runs the assistant in Python on the Claude API with `claude-opus-5-6` and adaptive thinking, and the loop resends each response whole after a glossary lookup.

Both places are real. Thinking, the reasoning Claude produces while it works, is part of the output total of the response that generates it, so `response.usage.output_tokens` already includes it. The loop then appends that response to `messages`, and the same thinking returns as input on later requests of the conversation. A cost estimate should therefore treat the thinking count as a share of output, without adding it on top, and should expect it on the input side afterward. Trimming the blocks is no shortcut: the API returns a 400 error if a tool loop edits or rebuilds thinking blocks.